**A research agent in a few lines of code**

Autonomous gathering and synthesis of information is the first thing that Anthropic's Claude Agent SDK cookbook demonstrates. The agent searches with the WebSearch tool, gains multimodal ability through the Read tool, and is specialized by a system prompt. Its loop uses `query()` with async iteration, while `ClaudeSDKClient` manages conversation context. The notebook, `00_The_one_liner_research_agent.ipynb` in claude-cookbooks, is paired with the `research_agent/` folder and titled "The One-Liner Research Agent".